The iubenda plugin for Claude, listed in the Claude marketplace as "iubenda: Privacy policy & cookie banner", generates three documents for a website or app: a privacy policy, a cookie policy, and terms and conditions. After producing them, a user can set up a cookie banner with the same plugin. The banner's job is to collect cookie consent from the site's visitors.